`distinct_skills_used_count`, a field in the `chat_metrics` object of Claude Enterprise Analytics API user activity, is `null` when you filter user activity by project. It illustrates a general rule: individual fields inside per-product metric objects can be `null`, which means the value is not available. The Claude Enterprise Analytics API reference shows which fields can be `null`.